Can a printout from the agent be trusted? A crossword publisher's developer asked her clue-checking agent to show the plan behind last night's job and received a tidy code block, which her editor wants to treat as proof of what ran.

On Claude Managed Agents (beta), an agent asked to print the workflow of a dynamic workflow run writes it out again from its own context. The result is the agent's copy and not a record, and the editor should be told so. To verify it, the developer compares the phase names in the printout with those in the `workflow_run.created` event of that same run. The event cuts names to 64 characters, so a longer name in the printout is compared on that shortened form.

If the names don't match, the workflow counts as unobtained, and the run's events and threads become the material to work from.